A logistics customer has asked for a custom export screen, and the product team said no. Hana, a customer success manager, has to tell them honestly without ending the conversation.

For this she can use the template for a feature request that won't be built, part of the `/draft-response` skill in the customer-support plugin from Anthropic's knowledge-work-plugins repository. The reply first acknowledges why the capability would be valuable for the customer's use case. It then says that this "isn't something we're planning to build in the near term" and gives the primary reason in an honest, respectful way, for example that it serves a narrow use case or conflicts with the architecture direction.

So that the customer can still reach their goal, the template lists alternatives or workarounds. It notes that the request is documented in the feedback system and asks, "Would any of these alternatives work for your team?"